**Q: New to EFS, so forgive the basic question. If our offering on Claude Platform is non-promptable, can everybody really sit on one user profile? What's the catch?**

Mostly yes, with an exception and a risk. When you offer Enterprise Frontier Safeguards (EFS) on Claude Platform, one user profile marked as non-promptable can cover all of that offering's end customers (your own customers), apart from those who must be eligible.

The exception covers end customers who store their own safety data and review their own Safety Cases. Create a separate user profile for each of them.

The risk comes from sharing. A restriction or ban placed on a shared user profile affects every end customer that the profile covers.